A ski resort runs a lift-pass agent, a lesson-booking agent and a snow-report agent. To learn how consumption splits among them, its developer has been opening sessions one after another and typing numbers into a spreadsheet.

Claude Platform can do that grouping for Claude Managed Agents (beta). For a quick look at token usage by agent, he opens the **Usage** page in the Claude Console (`platform.claude.com/spending/api-usage`) and sets **Group by** to **Agent**.

For a report that runs from code, the Usage and Cost Analytics API offers two groupings of session usage:

* `agent_id` breaks usage down by agent, separating the three resort agents.
* `session_id` breaks usage down by individual session.

He groups by `agent_id` for the overall split, then by `session_id` when he wants to see which particular conversations account for the usage.